**Least privilege and least agency compared**

Anthropic's guide "Zero Trust for AI Agents" sets two related principles side by side. Least agency, which the guide describes as a new term coined by OWASP, extends least privilege to agentic applications.

| | Least privilege | Least agency |
|---|---|---|
| Applies to | Users and systems | Each agent tool |
| Limits | What they can access | What the tool can do, how often, and where |

Tools are the unit of control under least agency, and tool access is what lets an agent interact with APIs, databases, file systems and external services. That access includes the Model Context Protocol (MCP), which standardizes how agents connect to these resources. The guide warns that a compromised MCP stack can lead to data theft, malicious code execution and sabotage.

Three examples in the guide show least agency in practice:

- A database tool gets read-only queries.
- An email summarizer gets no send or delete rights.
- An API gets minimal CRUD (create, read, update, delete) operations.

A second term from the guide, blast radius, describes what is at stake in such choices. Blast radius measures the potential damage if something goes wrong. An agent whose reach is read-only access to a single database has a small one, whereas an agent holding administrative access to cloud infrastructure has an enormous one. Read-only database access therefore appears in the guide both as an example of least agency and as an example of a small blast radius.